**Q: I tightened the allowed folder list in Claude Desktop while a developer's SSH session was running with their app away. Does it bite immediately? I also saw Read open a file outside our list.**

Both points relate to changes to `allowedWorkspaceFolders`, the managed folder list, in Claude Desktop v6.6395.0 (2026-11-17).

Over SSH to Linux and Mac hosts, file work in the folders a session started with went on while the app was away. A tighter list reached a running session only when the app was back, so your change did not apply immediately.

In local Code sessions, the Read tool could open a long tool result that its own session had saved, outside the listed folders. If that describes the file you saw, the read was expected.